A veterinary-supplies wholesaler connects its private catalog server to claude.ai. The engineer who deployed it never generated a certificate by hand and wonders where the encryption credentials came from.

They came from `setup`, one of three parts in a typical install of a Claude Enterprise MCP tunnel, which exposes a private Model Context Protocol (MCP) server as a custom connector in claude.ai. `setup` creates the server certificate for `mcp-proxy`, the proxy that matches requests to routes, and the certificate authority (CA) that signs it. With a setup token, it adds the CA to the tunnel so that Anthropic can verify the certificate. Scheduled runs renew the certificate.

In this default arrangement, `setup` relies on the tunnel certificate API, and that API is in beta. The dependency applies to every install except one where the organization uses its own certificates.